A graduate student studying automated fact-checking is puzzled: how can a reviewer verify a statement from a report it has never read? The Clinical Trial Forecast skill in Anthropic's anthropics/life-sciences repository works under exactly that arrangement. Its claim checkers work from public sources and never see the report.

The claim-extraction prompt handles this by requiring two extra fields for each claim, `public_claim` and `public_context`. They contain the same checkable assertions as the original, restated so that they stand alone and so that nothing confidential leaves the project. The restatement does not blur public information: the trial, the drug and every public fact keep their names and numbers exactly. A checker thus receives a self-contained statement with precise public details to look up.